A digital library had Claude write long summaries for 60,000 books in a single asynchronous job. The developer's small worker machine runs out of memory when it loads the whole output at once, and an editor separately asks where she can grab the file herself.

The Message Batches API makes a batch's results available for download at the `results_url` property on the Message Batch. They can also be downloaded in the Console, provided the organization's permissions allow it, so the editor's access depends on those permissions.

For the worker, the recommended approach is streaming, because results can be large. The Python SDK streams them in memory-efficient chunks when you iterate:

```python
for result in client.messages.batches.results(batch_id):
    print(result.custom_id)
```

Each summary can be saved as it arrives, so the machine doesn't need to hold all 60,000 at the same time.